Response streaming is a Claude API capability that delivers a reply piece by piece while Claude is still generating it. It addresses a user experience problem in chat applications: a complete response can take 10-30 seconds to generate. Without streaming, the person who asked the question watches a loading spinner for that whole period. With streaming, text appears chunk by chunk as it is produced, and the application feels much more responsive.